During code review on a tabletop role-playing campaign manager, a teammate asks which rules the session-renewal code was built from. The author followed the guide called Refresh the OAuth tokens, although the app only logs players in with their Claude accounts.

That guide, and the refresh rules in OAuth endpoints and parameters, cover billing connections only, the kind that Linked billing creates. Signing in with Claude, a Beta Service, has its own refresh rules that replace them, so the code needs to be checked against these:

* Every refresh replaces the `refresh_token`, with no grace period for the old one.
* Refreshes go out one at a time.
* After no response, a 429, or a 5xx, the app retries with the same token.
* A new sign-in can end earlier tokens.
* A refresh can send a narrower `scope`.